The AskUserQuestion HTML previews demo for the Claude Agent SDK (TypeScript) starts with three commands:

```bash
npm install
cp .env.example .env
npm run dev
```

After copying the template, open `.env` and replace the placeholder with an Anthropic API key. Skip the `.env` step if `claude login` has already been run. With the dev server up, open http://localhost:5173 and click **Run** on the prefilled prompt. Each preview is a full HTML fragment, so generation can take a moment, and the status line shows progress.